Every month a school district's budget analyst loses time to the same two questions, sent around the office: which enrollment forecast is the finished one, and who altered the total. He wonders what a tool such as Rockhopper, listed in the Claude marketplace, claims to change about that routine. Rockhopper's stated difference is that the AI pulls the right version of a file and its full history automatically, so users do not dig through folders or ask around to confirm what is current. Rockhopper phrases the two questions it aims to remove as "which version is final" and "who changed this number." By its account, users stay focused on the work and know exactly where every number came from.